Every Monday, a restaurant group's purchasing script visits supplier websites to collect produce prices, and every redesign breaks its selectors. The developer wants Claude to work through the pages itself. On the Claude API, this is the browser use tool: `/v1/messages` with the `browser` toolset.

It is a client-side tool. Anthropic does not run the browser actions, and it does not retain page content beyond standard API handling. In the Messages API, the tool is accordingly eligible for zero data retention (ZDR), both Legacy ZDR and the beta Enterprise Frontier Safeguards (EFS) ZDR.

HIPAA readiness is a separate arrangement, and it does not cover the browser use tool. Requests that include the tool are not blocked, so a successful response proves nothing about coverage. An organization with HIPAA readiness enabled must not send protected health information (PHI) through it.